Ingrid trains new hires in a logistics firm's operations team and is writing a one-page reference on handling contracts from a Claude chat. She has sorted most of the operations into groups, and she still needs the exact names of those that deal with the agreements themselves.

In the Lumin plugin for Claude, listed on the Claude marketplace, there are two agreement tools: `lumin_post_agreement` and `lumin_get_agreement_file`. They are two of the 16 tools that the plugin lists. The plugin's description says that connecting Lumin to Claude lets users create agreements, send them for signature and track them through to completion. Ingrid should keep `lumin_get_agreement_file` apart from the similarly named `lumin_get_signature_request_file` in her reference, since the second is a separate tool in the signature-request group.